**Q: New to MCP Apps in Claude. What's an "inline card" and when would I choose it?**

An inline card is one of the display modes for an MCP App, the interactive interface that appears in Claude's conversational flow. It's a compact component embedded directly in the conversation, and it should stay focused. Choose it for:

* Status updates and confirmations
* Simple data displays or selections
* Brief summaries with optional expansion
* Quick actions that continue the conversation

A confirmation that a booking went through is a typical fit. When you need to show several comparable items side by side, the inline carousel is the placement meant for that, and the side panel and full screen are the other options.